# Welcome note for developers joining a team that self-hosts Claude Managed Agents

Our applications call a self-hosted Claude Managed Agents server at `https://cma.example.com`. That server also has a browser console, and this note covers your first visit.

**Go to the right place.** Open `https://cma.example.com/`, the same address that the applications use. The Claude Console at platform.claude.com is a different thing, and the console on our server displays only what is on our server.

**Sign in.** Click **Continue with SSO**, and authenticate with the identity provider. Don't look for a place to paste the server API key, because the console doesn't accept it. A message that logging in isn't set up on this server means that an administrator still has to set up sign-in, so ask one.

**Expect short lists at first.** With the `developer` or `user` role, you see all of the environments. Agents, sessions, credential vaults, memory stores, and skills appear only if you created them under your own sign-in. Administrators see everything on the server. Roles work this way in the API too.

**Make something of your own.**

1. Select **Agents** in the sidebar, and click **Create agent**.
2. Choose a starting point, for example **Blank agent**, and type a name.
3. Click **Create agent** to open the agent's page.
4. Click **Start session**, select an environment, and click **Create session**. Choose an environment that a worker is polling, because a blank agent's built-in tools run on a worker.
5. Type a message in the box at the bottom of the session's page, and send it.

The page updates while the agent works.